**Q: Tool use with Claude: what's the sequence, start to finish?**

It is a back-and-forth between your application and Claude in four steps:

1. **Initial request:** your application sends the question plus instructions for getting extra data from external sources.
2. **Tool request:** Claude decides it needs more information and asks for the specific data.
3. **Data retrieval:** your server runs code that fetches that data from external APIs or databases.
4. **Final response:** your application sends the data back, and Claude writes a complete answer from the original question and the fresh data.

Control alternates between the two sides, with your application starting the exchange and Claude producing the final answer.